Shift supervisors at a bakery plant consult a Claude assistant about production procedures a few times an hour. Each request begins with the same long procedures manual, and the gaps between questions usually exceed five minutes. The developer postponed moving to a longer-lived cache because her team avoids shipping features that need a beta header.

Prompt caching on the Claude Platform offers a 5-minute duration and a 1-hour duration, and the plant's question pattern suits the longer one. Her objection no longer holds: on August 13, 2025, the 1-hour cache duration for prompt caching stopped requiring a beta header.

She can cache the procedures manual with the 1-hour duration and send the request without any beta header for it. Older sample code that attaches a beta header just for the 1-hour duration reflects the requirement that existed before that date.